A bicycle shop owner used to close her books with one ledger and one card processor. She has since added an online store, company cards for two mechanics and a payroll service, and she wonders whether month end now needs a different routine.

With the month-end-prep skill in Anthropic's small-business plugin (GitHub repository anthropics/knowledge-work-plugins), it does not. The skill maps its additional sources in the file `reference/v2_sources.md`. They include Shopify, NetSuite, Xero, MYOB, Zoho Books, Ramp, Expensify, Gusto and QuickBooks Payroll. Each one feeds more data into the reconciliation without changing its shape. In the skill's words: "Same close sequence, same packet. More sources reconciled." She still goes through the same steps in order, and she still receives the close packet, which is an xlsx workbook plus a one-page PDF summary.